**Q: Since the claude-cookbooks content moderation pipeline enforces content rules, it should be a good choice for detecting violence or CSAM too, right?**

No. The README of Anthropic's content policy enforcement cookbook says its pattern is "the wrong tool for standard single-category detection like CSAM or violence," and it names dedicated classifiers as the right choice for that work. The pattern in question has three parts: a compiler in which Claude turns policy clauses into rules, an extractor in which Claude reads each submission into typed fields, and a plain-Python rule engine that produces the verdict. According to the README, that arrangement fits cases such as a policy of your own that changes often.